"It's an admin key, so why am I forbidden?" asks a developer wiring a company's Claude Enterprise directory into a security-monitoring tool. His secret begins with `sk-ant-admin01-`, and every request for the organization list comes back as 403 Forbidden.

The prefix explains the failure. `sk-ant-admin01-...` marks an Admin API key, and the Compliance API directory and effective-settings endpoints reject that key type. The only type they accept is a Compliance Access Key, which looks like `sk-ant-api01-...`. It is created in claude.ai, or at admin.claude.com if the parent organization is enrolled in Centralized Management.

After provisioning one with the `read:compliance_org_data` scope, he sends it in the `x-api-key` header:

```bash
curl --fail-with-body -sS \
  "https://api.anthropic.com/v1/compliance/organizations" \
  -H "x-api-key: $ANTHROPIC_COMPLIANCE_ACCESS_KEY" \
  -H "anthropic-version: 2026-10-21"
```